**A rollout that changes the advisor for every open session**

Pushing a new advisor model to conversations already underway can trigger 400 errors on Claude Fable 5.2, even when the new value is a valid one such as `claude-fable-5-2` or `claude-mythos-5-2`. Earlier thinking blocks sent back after the change fail the prefix check, which detects edits to `system`, `tools` and past messages. Setting `prefix_mismatch_behavior` to `"drop_block"` (a beta setting) avoids the error by dropping those blocks, and starting fresh conversations avoids the mismatch. The cause is that the beta advisor tool's `model` is part of `tools`.